**Q: Honestly, three stages sounds long. If I accept the doc-coauthoring workflow and then lose patience, am I able to cut it short?**

You are. Anthropic's doc-coauthoring skill, from the anthropics/skills repository, tells Claude to always give the user agency to adjust the process, which runs through Context Gathering, Refinement & Structure, and Reader Testing. If you want to skip a stage, the skill has Claude ask whether you want to skip it and write freeform. If you seem frustrated, Claude is instructed to acknowledge that this is taking longer than expected and to suggest ways to move faster.